**Q: I thought multi-turn conversations with a hosted Claude Agent SDK agent only worked on the Kubernetes setup in the Claude Cookbook. Is that so?**

They work on Docker and Modal as well. The hosting guide calls these long-running and hybrid sessions (patterns 2 and 3), where a process holds or rehydrates conversation state across turns. The Python `server.py` in the Cookbook's "Hosting your agent" notebook implements them with `resume=`, which picks up a session the SDK wrote to disk, plus the `/data` volume where sessions are kept. Tier 1b (the server on Docker), tier 2 (Modal) and tier 3 (Kubernetes) all serve this shape. They differ only in who keeps the process alive and how callers reach it.